The wave step of `/math-proof:siege`, a skill in Claude Code's math-proof plugin, launches one worker sub-agent for each of the round's query files, all in a single message. Rounds before ESC_ROUND, the escalation round (4 by default), use `math-proof-worker`; round ESC_ROUND and later use `math-proof-worker-deep`. Queries that do not come back answered are re-run once. After that re-run the FLOOR stop rule applies, where the floor, given in ledger.py's WAVE verdict, is the fewest queries that may come back answered or partial.